**I assumed a new model means relearning the limits. Will my Claude Opus 4.7 image-analysis app need rework for Claude Opus 4.8?**

The image limit stayed where it was. When Claude Opus 4.8 launched on May 28, 2026, it supported high-resolution image input up to 2,576 pixels on the long edge, identical to Claude Opus 4.7. It also shipped with the same set of tools and platform features as Claude Opus 4.7.

One restriction carried over as well. Setting any of the sampling parameters `temperature`, `top_p`, or `top_k` to a non-default value returned a 400 error on Claude Opus 4.8, exactly as on Claude Opus 4.7. An app that already left those three parameters at their defaults had nothing to change there.